**Seeing when a conda mirror for Claude Science was set or removed**

An organization can save the HTTPS address of its own conda channel mirror in the Claude Science package mirror settings. The Compliance API shows the address before the change as a string in `previous_value` and the address after it in `current_value`; a null on either side indicates that no mirror was configured at that moment. Inside a `ClaudeOrganizationSettingsUpdated` activity, this entry carries the type `claude_science_package_mirror_conda_channel_changed`.